**Q: We're on a Claude Team plan and want to run patient records through Claude. Can we just switch on some HIPAA mode?**

Not on a Team plan. The HIPAA-ready version of Claude is offered only on Enterprise plans, whether self-serve or sales-assisted. Team plans can't enable HIPAA, and neither can the individual plans (Free, Pro, Max, and Ultra).

The HIPAA-ready Enterprise offering exists for organizations that choose to process protected health information (PHI) through Claude. It combines a Business Associate Agreement (BAA) with functionality and safeguards designed to support your organization's HIPAA compliance requirements. To process PHI through Claude with this offering, your organization has to be on an Enterprise plan first.